**Q: I gave my Enterprise Admin API key `read:compliance_activities`, but nobody has turned on the Compliance API yet. Can I still pull the Activity Feed?**

Not yet. You picked the right scope, since `read:compliance_activities` is the one that reads the Activity Feed, but Compliance API scopes work only while the Compliance API is on. That condition applies to all four of them:

- `read:compliance_activities`
- `read:compliance_user_data`
- `delete:compliance_user_data`
- `read:compliance_org_data`

Holding one of these on a key isn't sufficient by itself. The Compliance API has to be on when you make the call.